**Who can open the link to a Claude smart report**

Having the link to a shared report isn't enough to read it. A colleague who wasn't added as a recipient can't open it unless they're an admin who can already view reports. Recipients, who are individual users in the same Claude Enterprise organization, reach the report through the sharing link and no other way. To add someone, use the "Share" button on the smart report and add them there.